**Streaming a Claude tool call in TypeScript: which field has the text, which has the tool arguments?**

Both come through `content_block_delta` events from the Claude API, and `event.delta.type` tells them apart. A `text_delta` holds text in `event.delta.text`. An `input_json_delta` holds a fragment of the tool's JSON input in `event.delta.partial_json`.

```typescript
if (event.type === "content_block_delta") {
  switch (event.delta.type) {
    case "text_delta":
      process.stdout.write(event.delta.text);
      break;
    case "input_json_delta":
      process.stdout.write(event.delta.partial_json);
      break;
  }
}
```

Timing depends on the tool definition. With `eager_input_streaming: true` set on the tool, the fragments arrive immediately. Without that setting, the API buffers each tool-input parameter and `input_json_delta` shows up in one burst at the end.